A growing e-commerce brand that wants to query its orders, inventory, fulfillment, EDI (electronic data interchange) and accounting through Claude, and have work done in those areas, can find a connector for this in the Claude marketplace on claude.com. It links Claude to Fulfil, which its listing describes as "the ERP for growing e-commerce brands," ERP meaning enterprise resource planning.